**Q: Does every item in the reg-feed-watcher digest get its own summary? I figured even the low-priority ones would.**

Low-priority items don't. In Step 3 (Enrich), the reg-feed-watcher skill from Anthropic's claude-for-legal regulatory-legal plugin enriches only items classified above the FYI tier. Each of those receives a one-line summary of what changed, a link to the source, and an effective date or comment deadline if one applies. It also gets a relevance hook explaining why it might matter to you, along the lines of "this is about [practice you do]". FYI items are counted and are not summarized individually.